# Allowing subdomains and an empty tab

A campground-availability agent needs Claude to reach a park site, that site's subdomains, and a blank page. The developer has been listing each subdomain by hand.

Anthropic's example URL check for the browser toolset class (beta, Python and TypeScript SDKs) shows a shorter pattern, though it is not a production policy. A host passes if it equals a listed name or ends with a dot plus that name. The scheme must be `http` or `https`, and `about:blank`, compared case-insensitively, is the sole exception.

```python
import re
from urllib.parse import urlsplit

ALLOWED_HOSTS = ("example.com", "iana.org")
SCHEME_PREFIX = re.compile(r"[a-z][a-z0-9+.-]*:", re.IGNORECASE)

def is_allowed(url: str) -> bool:
    if url.lower() == "about:blank":
        return True
    with_scheme = url if SCHEME_PREFIX.match(url) else f"https://{url}"
    try:
        parts = urlsplit(with_scheme.replace("\\", "/"))
    except ValueError:
        return False
    host = parts.hostname or ""
    listed = any(host == name or host.endswith(f".{name}") for name in ALLOWED_HOSTS)
    return parts.scheme in ("http", "https") and listed
```

A `ValueError` from `urlsplit` counts as a refusal. The TypeScript version parses with `URL.parse`.